One value is given directly and the other is read from a file when a self-hosted Claude Managed Agents server uses AppRole with HashiCorp Vault (`secret_store.type: hashicorp_vault`). The role's `secret_id` lives in a file, whose path goes in `secret_store.approle.secret_id_file`. The role's ID is the direct value, set in `secret_store.approle.role_id` (`CMA_SECRET_STORE__APPROLE__ROLE_ID`). AppRole login requires both. The server expects the method to be mounted at `approle`, and `secret_store.approle.mount_path` changes that location.